**Which TRES skill handles a ledger or reconciliation task**

In the TRES Finance plugin for Claude Code, resolving reconciliation gaps falls to `tres-recon-gaps`, and checking balances against DeBank to `tres-asset-balance-validation`. ASC 845 swap repricing that zeroes clearing account residuals is `tres-asc845-swap-reprice-skill`. Adding an explorer transaction to the ledger uses `tres-explorer-tx-to-ledger`, diagramming and explaining its flow uses `tres-tx-story`, and matching transactions to ERP invoices or bills uses `tres-invoice-bill-matching`. Cost basis calculation, strategy, issues, reevaluations and exports belong to `tres-cost-basis`, and sub-transaction rollup rules to `tres-rollup-rules`. All eight appear in the known-skills table of `tres-request-skill-update`.